**The 16 hex characters in the gateway `/login` prompt**

A developer connecting Claude Code to a self-hosted Claude apps gateway sees 16 lowercase hexadecimal characters, without colons, in the `/login` prompt. The developer needs a reference value to compare them with, so the administrator should distribute the expected value together with the gateway URL. Running the pipeline below on the certificate file strips the colons and lowercases the letters to match the prompt's format:

```bash
openssl x509 -noout -fingerprint -sha256 -in cert.pem | cut -d= -f2 | tr -d : | tr 'A-F' 'a-f'
```

Its output is the certificate's complete SHA-256 fingerprint, of which the prompt displays only the start.